With Linked billing (beta), a Claude API request marked for the customer to pay is either billed to that customer or refused. Anthropic never switches the charge to the developer. One cause of refusal is that no credit on the customer's account can pay for the request. The developer can send the refused request again as developer-paid, provided Anthropic hasn't limited the developer's organization to billing customers:

```json
"billing_policy": { "bill_to": "self" }
```